For a fundraising site written in Go, a volunteer wants Claude to add two pledge amounts using real arithmetic in her code. She has the addition written, and needs to know what it takes to offer it to Claude.

The Go SDK's tool runner, a beta helper that executes tools when Claude requests them, provides `toolrunner.NewBetaToolFromJSONSchema`. It takes three arguments in order: the tool name, a description string, and a handler function. No schema is passed, because the SDK reflects on the handler's input struct (here `CalculateSumInput`, with integer fields `A` and `B`) to produce one. The call returns the tool and an error:

```go
calculateSum, err := toolrunner.NewBetaToolFromJSONSchema(
	"calculate_sum",
	"Add two numbers together.",
	func(ctx context.Context, input CalculateSumInput) (anthropic.BetaToolResultBlockParamContentUnion, error) {
		return anthropic.BetaToolResultBlockParamContentUnion{
			OfText: &anthropic.BetaTextBlockParam{Text: fmt.Sprintf("%d", input.A+input.B)},
		}, nil
	},
)
if err != nil {
	log.Fatal(err)
}
```

She checks `err` before using `calculateSum`.